**I'm writing a runbook. In what order does the Connect workload wizard ask for things?**

Start at `platform.claude.com/keys/workload-identity` in the Claude Console and select **Connect workload**. This wizard sets up Workload Identity Federation for the Claude API in this sequence:

1. Choose your identity provider.
2. Fill in the issuer configuration, the match conditions for incoming JWTs, and names for the service account and the federation rule.
3. Optionally verify the issuer.
4. Test the connection.

One pass creates all three resources: the issuer (your registered OIDC provider), the service account (the non-human identity the workload acts as) and the federation rule that binds them. If the runbook later becomes automation, the Admin API manages the same resources programmatically.